Prompt caching can be enabled on search results that a Python tool returns by editing them mid-loop. With the Claude API's Python SDK tool runner (beta), wait for a message whose `stop_reason` is `"tool_use"`, then fetch the pending user-role dict of results and set `cache_control` on its `"tool_result"` blocks. Hand the edited dict back together with the assistant message, which prevents the original from being auto-appended. The two methods involved are `generate_tool_call_response()` and `append_messages()`. `search_documents` is a tool defined elsewhere.

```python
client = anthropic.Anthropic()
runner = client.beta.messages.tool_runner(
    model="claude-opus-5-6",
    max_tokens=1024,
    tools=[search_documents],
    messages=[{"role": "user", "content": "Search for information about the climate of San Francisco"}],
)

for message in runner:
    tool_response = None
    if message.stop_reason == "tool_use":
        tool_response = runner.generate_tool_call_response()  # {"role": "user", "content": [...]}

    if tool_response is not None:
        for block in tool_response["content"]:
            if block["type"] == "tool_result":
                block["cache_control"] = {"type": "ephemeral"}
        runner.append_messages(message, tool_response)

    print(message.content)
```